**Rules for `on` in a Claude Code mod's `register` function**

`on` is the function that `register` receives in a Claude Code mod (v2.1.287 or later) for attaching hooks to events. The event name in each call must be a string literal:

```javascript
export function register(on) {
  on('tool.call', async ($, e, next) => {
    return next(e)
  })
}
```

A variable, or a loop over a list of names, fails with `the event name passed to on() is not a string literal`. A second variable or parameter called `on` inside `register` fails validation with `"on" is declared again (shadowed)`.